A request that lists a Sonnet model as its fallback or advisor needs a different name there after a switch to Claude Opus 5.6, whether the Messages API code ran on Claude Sonnet 5.6 or Claude Sonnet 5.5. The older of the two has more to do. From Claude Sonnet 5.5, you state an effort level yourself, and Amazon Bedrock computer use adopts the toolset in place of `computer_20251124`. One thinking type must also be deleted from those requests: `between_tools`.